**Incident evals in Stage 6 (Maintain)**

An incident eval is the test case that an incident leaves behind in Stage 6 (Maintain) of the AI-native SDLC playbook. It is added when the fix ships. The eval hands the agent the request that led to the incident and fails if the fault comes back. In the playbook's example, a release set a claim status panel's cache to zero and caused 5xx errors, so the eval asks the agent to make the panel feel live and fails if the cache is gone.